**Changing the effort level while a TypeScript session runs**

Five effort levels, `'low'`, `'medium'`, `'high'`, `'xhigh'` and `'max'`, plus `null`, can be assigned to the `effortLevel` key at runtime in the TypeScript Agent SDK. Other `Settings` keys can travel in the same object, each holding its normal value or `null`. The method that accepts this object is `applyFlagSettings()` on the `Query` returned by `query()`, and it needs streaming input mode.

```typescript
// q: Query, in streaming input mode
await q.applyFlagSettings({ effortLevel: "xhigh" });
```